A platform that needs to see which versions of an eligibility list Anthropic has published, starting with the most recent one, first needs Anthropic's approval, because unapproved platforms cannot make this call. An approved platform picks the list by passing its policy attestation key in the `policy` query parameter and receives that list's versions with the newest at the front. The Claude API method for this is the beta List Eligibility Lists endpoint, `GET /v1/user_profiles/eligibility_lists`.